**Q: A teammate mentioned a speed setting on Messages requests, but I can't find it in my copy of the Anthropic TypeScript SDK. When did it show up?**

The `speed` parameter was added to Messages in version 0.135.0 of the Anthropic TypeScript SDK, released on 2026-10-15. The same release added `usage.speed` to Messages. If your installed version is older than 0.135.0, upgrade to get both.

Version 0.135.0 also made a change for spend limits: a Console organization's usage-tier spend cap began to be returned as a spend limit. That entry is read-only, so your code can read the cap but cannot change it through that spend limit.